**Anthropic Support and requests for a different Claude billing address**

Anthropic's Support team handles requests from Claude customers who need a billing address that differs from their payment method address. The customer contacts Support and provides documentation verifying their primary business location. Non-US customers supply a VAT registration certificate matching the requested location, and US customers supply state of incorporation, business license, or tax ID documentation.